**Q: How big is the Zoom Rooms API? I'd like a sense of its shape before I start building.**

The inventory in the partner-built Zoom plugin (`rooms.md`, repository anthropics/knowledge-work-plugins) counts 121 endpoint operations across 70 path templates, grouped under 10 tags. A tag is a named group of related operations.

| Tag | Operations |
|---|---|
| Workspaces | 33 |
| Zoom Rooms Content | 31 |
| Zoom Rooms | 20 |
| Zoom Rooms Location | 10 |
| Zoom Rooms Calendar | 7 |
| Zoom Rooms Tags | 7 |
| Visitor Management | 6 |
| Zoom Rooms Account | 4 |
| Zoom Rooms Devices | 2 |
| Room Apps | 1 |

Workspaces and Zoom Rooms Content together account for 64 of the 121 operations.